**After rotating our CMEK key material, do we need to update anything in Claude? And can the old versions be switched off?**

Nothing needs updating in Claude. With customer-managed encryption keys (CMEK), you rotate the key material within the same key in your own key management service (KMS), on whatever schedule you choose. Rotation requires no action on the Claude side, and there is nothing to undo afterwards.

Don't switch off the old versions, though: keep earlier key versions enabled after you rotate. This applies to rotation within the same key. Moving a workspace or organization to a different key is another matter, and it isn't possible once a key is attached.